Order receipts from a bike-parts shop go to whatever address the customer's Claude account had on the day of login, and some customers have since changed it. The developer wants the latest address without making anyone log in again.

With signing in with Claude, which is a Beta Service and can change, a token refresh supplies it. When the refresh's scopes include `email`, along with the `openid` scope needed to receive an ID token at all, the refreshed ID token carries the account's current address in its `email` claim.

That token says nothing about verification. An ID token from a refresh never includes `email_verified`, the claim that is `true` at sign-in when the address is verified. Its absence after a refresh doesn't show whether the address is verified, so the shop's code can't read the gap as a yes or as a no.